A README that needs updating, API documentation that has to be written, code comments, a user guide: each of these is technical documentation that you can delegate to Claude, whether it must be created from scratch or revised. One place to do so is a cloud session in Claude Code, which works on your GitHub repository from cloud infrastructure without your active supervision.